**Timeline: AppFolio's path from traditional ML to Claude 3 Haiku**

AppFolio, a real estate software company, uses Claude in Realm-X, the generative AI solution embedded in its platform. Anthropic's case study of AppFolio traces how it got there. The time spans below count back from when AppFolio's staff spoke for that case study.

**Over five years earlier: traditional machine learning.** Chief Scientist Christfried Focke said, "We've been investing in AI for over five years now, starting with traditional ML."

**About three years earlier: a shared platform.** Focke said AppFolio then "started investing in a platform approach to democratize AI across all our product development teams."

**Generative AI emerges.** The case study says the platform-first strategy proved crucial at this point. ML ops, security, and data governance had been centralized into a foundation that any team could use safely. In Focke's account, this made things less onerous for developers who may not be ML experts, and their ability to implement AI in a safe and sustainable way accelerated AppFolio's impact on customers.

**Early generative AI work: adoption drops off.** AppFolio's initial solution responded slowly. Testing showed that response latency, the delay before a reply arrives, was affecting user engagement.

**The move to Claude 3 Haiku.** AppFolio turned to Claude 3 Haiku. Teddy Ho, Principal Product Manager, credited the model together with AppFolio's own engineering work: "When Haiku came out, that actually was a big time saving, paired with some changes on our infrastructure, we really made a big revamp in the experience particularly when it comes to latency. We almost tripled our adoption."